**Q: I'm modeling batch outcomes for the Claude API in my own code. What variants can the result of a single request take?**

There are four. In the beta Message Batches API, which processes batches of Message creation requests, `BetaMessageBatchResult` is the processing result for one request, and it is defined as one of these types:

```
BetaMessageBatchResult = BetaMessageBatchSucceededResult or BetaMessageBatchErroredResult or BetaMessageBatchCanceledResult or BetaMessageBatchExpiredResult
```

The names correspond to a request that succeeded, errored, was canceled or expired. Because `BetaMessageBatchResult` describes an individual request and not the whole batch, code that handles results needs to cover all four types for each request that it reads.